**Archived memory stores: what is blocked and what remains**

An archived memory store in the Claude API accepts fewer operations than an active one. A memory store is a named container for agent memories, represented by the beta `BetaManagedAgentsMemoryStore` object. After archiving, it can't be attached to new sessions, the store can't be updated, and its memories can't be created or updated. Four things still work: reading its memories, deleting its memories, redacting their versions, and deleting the store. Archiving itself can't be undone.